**Writing one error logger for our Claude integration in Python. Can I read `status_code` off whatever gets raised?**

Branch on the exception class, because the Anthropic Python SDK keeps the detail in different places.

`APIStatusError` is raised when the Claude API returns an error response. Its `status_code` holds the status, and its `response` holds the raw `httpx2.Response`, headers included.

`APIConnectionError` is raised when the SDK can't reach the API, or when a request times out, in which case you get the subclass `APITimeoutError`. There the detail is the underlying exception, stored in `__cause__`.

```python
import anthropic

client = anthropic.Anthropic()

try:
    client.messages.create(
        max_tokens=1024,
        messages=[{"role": "user", "content": "Hello, Claude"}],
        model="claude-opus-5-6",
    )
except anthropic.APIConnectionError as err:
    print(err.__cause__)
except anthropic.APIStatusError as err:
    print(err.status_code, err.response)
```